**Web page had injected instructions. Delete the whole tool result?**

*My agent fetched a page containing commands aimed at the model. It's in stored history now.*

Keep the block and replace what's inside. In a Claude API conversation the `tool_use` needs its matching `tool_result`, so swap the content for a short note:

```json
{
  "type": "tool_result",
  "tool_use_id": "<id of the original tool_use>",
  "content": "Content removed: it contained injected instructions."
}
```

Next, delete every `thinking` and `redacted_thinking` block after the first place the injected text appeared, because each one can repeat it. Finally, review the tool calls made since that result came in and undo whatever needs undoing. Also check summaries: if a compaction block holds the injected text, delete it and continue from your own summary.